Claude sign-in buttons serve return visits. A new user who signs up for your application with Claude (a Beta Service) while adding your connector never sets a password with you, so a password field gives them no way back in. Place the button on your login page next to the other sign-in options. Your planning should also cover people who later lose access to Claude.